**Decision Guide: Command, Skill or Agent in Windsor.ai for CRM**

The Windsor.ai for CRM plugin from the Claude marketplace offers several ways to examine data in a CRM (customer relationship management system). The right one depends on the question.

**When the contact list needs cleaning up,** run `/duplicate-contacts`. It finds contacts that share an email or a phone number, and it also lists the contacts that have no email.

**When the question is the state of the pipeline,** run `/pipeline-report`. The report breaks the CRM pipeline down by stage, value and owner, and it can draw on HubSpot, Salesforce, Pipedrive, GoHighLevel, Zoho or ActiveCampaign.

**When the question is how the latest week compares with the one before,** run `/weekly-crm-summary`. It sets the last 7 days in the CRM against the 7 days before on five measures: new contacts, new deals, won deals, won revenue and open pipeline.

**When the need is a ranking, a comparison or a trend in CRM performance,** the crm-insights skill fits. Working through Windsor.ai, it reports, ranks, compares and trends performance across HubSpot, Salesforce, Pipedrive, GoHighLevel, Zoho CRM and ActiveCampaign.

**When the job takes several steps,** use the crm-analyst agent. It is a CRM analyst intended for multi-step work across those same six systems, and the plugin's listing gives diagnosing why the pipeline shrank as an example.